# Troubleshooting: requests that fail after upgrading self-hosted Claude Managed Agents to 0.20.0

Several requests that succeed on release 0.18.0 of self-hosted Claude Managed Agents are rejected by 0.20.0. Match the symptom to one of these entries.

## Sending events returns `400`

**Cause:** The batch is too large. One request can carry no more than 50 events.

**Fix:** Split the batch across several requests.

## A session update that drops an MCP server returns `400`

**Cause:** The update removed the MCP server without also removing its toolset. The failed update leaves the agent's access in place.

**Fix:** Send a single update that removes both the MCP server and its toolset.

## A read under `/cma-server/` returns `400`

**Cause:** The request lacks an additional beta that four routes now require:

* `sessions/{id}/sandbox`
* `sessions/{id}/egress`
* `environments/{id}/sandbox_options`
* `admin/model_requests/{message_id}`

**Fix:** Add `self-hosted-2026-12-01` to the `anthropic-beta` header on each request to these routes. Don't put it in the client's default headers. A deployment that is still on 0.17.0 or earlier should add the value only after the upgrade.

## A session can't be created for an agent with subagents

**Cause:** One possibility is a skill name collision. Session creation fails when an agent and its subagents have two different skills that share a `name`.

**Fix:** Rename one of the skills, or remove it.

## `find-message` fails

**Cause:** The command was run from the old admin CLI, whose `find-message` command doesn't work against 0.20.0.

**Fix:** Run `cma-server-admin` from the new release's archive, the `.tar.gz` file that holds 0.20.0.